**An appended partial response that isn't accepted**

Appending a refusal's partial response to a retry can fail if that assistant content doesn't match or isn't accepted. The token stays in play: remove the assistant message and send again with it. A different remedy applies when a field, a message or a beta changed since the refused Claude request, namely putting it back or giving up the token. Both situations produce the same 400 error in the fallback credit beta (`fallback-credit-2026-07-01`):

```text
fallback_credit_token: request body (including render-shaping fields such as tool_choice/thinking) does not match the original refused request
```